**How do I turn down someone's request for a higher spend limit through the API?**

*"A member of our org asked for a bigger spend limit and I want to say no from a script. Which endpoint handles that?"*

Use Deny Spend Limit Increase Request, which is part of the beta organization API in the Claude API. Send a POST to this path:

```
POST /v1/organizations/spend_limit_increase_requests/{spend_limit_increase_request_id}/deny
```

Replace `spend_limit_increase_request_id` with the ID of the request you're rejecting. That ID is a string, and it is the only path parameter. The endpoint is meant for requests that are still pending: if the request has already been approved, the call comes back with HTTP 400.